**Amazon Bedrock and Google Cloud's Agent Platform: retention for covered models**

Amazon Bedrock and Google Cloud's Agent Platform both require retention to be enabled before an organization with zero data retention (ZDR) can access covered models through the Claude API. Covered models are Mythos-class models and similar future models that Anthropic designates, with prompts and outputs retained for 30 days. On Amazon Bedrock, retained data stays in AWS. On Google Cloud's Agent Platform, it stays in GCP.